Whose words are these? A developer running a museum's audio-guide chat agent on the Claude API has been pasting staff notices, such as "the east gallery closes early today, route visitors elsewhere", in front of whatever the visitor typed. The notice and the visitor's question arrive together as user text, although the notice comes from the people who operate the agent.

A mid-conversation system message separates the two. The harness appends a `{"role": "system", ...}` message to `messages[]`, and a Claude model that supports this treats it as an instruction with operator authority rather than as user text. It requires no beta header, and it leaves the cached prefix intact, unlike an edit to the system prompt. Not every model supports it. On those that don't, the fallback is a `<system-reminder>` text block in the user turn.